A consultant who needs market sizing slides, a competitor comparison, or a digest of survey findings can ask for them inside PowerPoint. The requests can be as plain as "Create a competitive landscape slide comparing 4 players," "Summarize these survey results," or "Build a market sizing section with TAM, SAM, SOM slides." Anything going to a client as final still needs human review. The tool that handles these prompts is the Claude for PowerPoint add-in.